Creators who previously couldn't navigate traditional website builders became part of Hostinger's addressable market, and fewer new users dropped off early, Anthropic's case study reports. It also says that building for the web, once a technical challenge lasting days, became a conversation that takes minutes. The case study credits these three outcomes, a wider market, reduced early-stage user churn and faster creation, to Hostinger's use of Claude in Hostinger Horizons.